# Troubleshooting flagged-message reads on Claude Platform

These entries cover the Safety Cases API (beta, part of the Compliance API), which lets you read the flagged messages in a Safety Case, a case Anthropic sends your organization to investigate.

**A message from a Claude Managed Agents session returns 404.**
Some flagged messages from sessions on Anthropic's Claude Managed Agents service do this. To get the session's ID, open the message's Transcript file in the workspace's Case bucket, the bucket where Anthropic writes these files. When the read succeeds, the session's ID is available in `details.content`, read the same way as in a Transcript file.

**The content doesn't match our own record of the exchange.**
This is expected, because `details.content` is not a verbatim copy. Thinking blocks are removed, MCP server tokens are redacted, and some URLs are cut to their host. An image or a document may appear as resized images or as a placeholder.

**A message is no longer readable, yet the case is still open.**
Expiry follows the message, not the case. `content_expires_at` is at most 28 days after the message's `created_at`, an open case doesn't extend it, and access can end earlier. Save each message when the case arrives.

**Unrelated API requests on my computer started failing.**
If you ran `ant auth login --profile flagged-messages --scope flagged_messages:read`, that profile became active for every client on the computer, and its token only reads flagged messages. When you are done, run:

```bash
ant auth logout --profile flagged-messages
```

Then return to your earlier CLI profile. With no other profile to return to, use `ant auth logout --all` instead.